**Q: I'm new to administering Claude. Is there one place that lists the skills and plugins we've approved? The list I found seems to have extra things in it.**

That place is the "Inventory" tab in Organization settings > Plugins & skills, available to Claude Team and Enterprise organizations. Every approved skill and plugin is listed there. The tab also lists skills and plugins that users created or shared, which may be the extra entries you noticed.

To see only your organization's items, set the **Source** filter to "Your organization." Submissions waiting for review are handled on a different tab of the same page, called "Requests."